**Q: I want raw audio from a Zoom Video SDK session on my Linux box. Is there any system-level audio setup I need before my code runs?**

Yes. On Linux the Zoom Video SDK requires PulseAudio for raw audio features, according to the Video SDK guide in the partner-built Zoom plugin from anthropics/knowledge-work-plugins. Install the package with `apt`, then create a configuration file at `~/.config/zoomus.conf`. That file holds a `[General]` section with one setting, `system.audio.type=default`. These commands do the whole job:

```bash
sudo apt install -y pulseaudio
mkdir -p ~/.config
echo "[General]" > ~/.config/zoomus.conf
echo "system.audio.type=default" >> ~/.config/zoomus.conf
```

The first `echo` writes the file with the section header, and the second appends the setting beneath it.